A facilities-management database has separate fields for parties, rent and maintenance duties. Its developer gets free-form lease summaries and hunts for keywords to decide which sentence belongs in which field, a script that breaks whenever the wording shifts.

Asking Claude to wrap each part of the summary in XML tags gives the script boundaries to work with. Anthropic's sublease example for Claude Opus 5.6 puts this instruction and sample in the prompt:

```text
Provide the summary in bullet points nested within the XML header for each section. For example:

<parties involved>
- Sublessor: [Name]
// Add more details as needed
</parties involved>
```

Since every section arrives between tags, a post-processing step can parse each one out and route it to its database field. The summaries become structured, each follows the same pattern, and the sections can be adapted to what the product needs.